"Bucket marked unhealthy: what now?" is the empty heading in a runbook for a farm-equipment rental service whose Claude workspaces write to the company's own bucket. The author needs the steps.

For customer-owned storage on Claude Platform, the signal is `status.healthy` set to `false` in the response from `GET /v1/organizations/external_storage/{external_storage_id}`, an Admin API request sent with the `anthropic-beta: efs-2026-10-01` header. The runbook can list three steps:

1. Tell the Anthropic account team at once, one time for each failure. The reason for speed is that Sealed Safety Data that doesn't reach the bucket might be lost.
2. Work on fixing the bucket.
3. Get the bucket again about a day after `status.last_checked_at`, the time of the latest check that reached a result.

If `status.healthy` is still `false` at step 3, the loop restarts at step 2. The same failure needs no second report.